# Writing footnotes for a chart of Claude models on SWE-bench Pro

An engineering blog plots Claude Fable 5.1, Claude Fable 5.2, Claude Opus 5.5 and Claude Sonnet 5.5 using Anthropic's SWE-bench Pro measurements. These four footnotes keep the chart accurate.

**¹ Problem set.** "Scores come from a 482-problem subset that Anthropic selected for compatibility with its evaluation harness; the Claude Opus 5.5 and Claude Sonnet 5.5 figures use 478 of them. They cannot be compared with the public leaderboard, or with the Claude Opus 5.5 system card, whose runs used `max` effort on a different problem set."

**² Runs per point.** "The Claude Opus 5.5 points (`low`, `medium` and `high` effort) and the Claude Sonnet 5.5 points (`medium` and `high`) pool two runs each. Claude Fable 5.1 ran once at its default effort on August 26, 2026, solving 92.3% of the 478 for $1.19 USD per solved task."

**³ Claude Fable 5.2.** "Comparisons with this model are counted over 463 problems. Its grading containers lacked network access, without which the reference solution fails on 15 of the 478. The Claude Fable 5.1 and Claude Opus 5.5 figures shown beside it were graded with network access."

Footnote 3 implies a layout rule: the 92.3% is a 478-problem count, so it belongs on a separate panel from any 463-problem result.

**⁴ Recall.** "The benchmark is public, and models can reproduce parts of its tasks from training. Anthropic recounted its caching, model, effort, upgrade and re-run comparisons without the problems that a model judge flagged. No direction reversed, ties remained ties, score gaps moved under 2 points, and no cost ratio changed by more than 11% of its value. Recall on unflagged problems is not ruled out."